A market-research app hit its spending cap while summarizing survey answers, and the developer wants the half-done job to pick up again. The job is a workflow run in Claude Managed Agents (beta): a program written by the agent that runs many agents, and that pauses when the session reaches its budget.

Raising the session's budget, or removing it, resumes the runs that the budget paused. A budget's amount is in cents, so "500" is $5. Two exceptions apply. If an interrupt also paused the runs, the budget change doesn't resume them; after raising or removing the budget, the developer sends a `user.message` asking the agent to continue its runs. And if the session's usage includes a model with no list price, raising the budget isn't enough: only removing it resumes the runs.